**September 1, 2026 (UTC) as a cutoff for saved instructions**

A move of personal account data into an organization that started before September 1, 2026 (UTC) hides a member's saved instructions from the Claude Compliance API's beta user preferences endpoint for Claude Enterprise organizations. It counts even if unfinished, and no domain claim is needed. A domain claim, which asks people to move that data or start fresh, has the same effect when the member started fresh or missed the deadline. Any organization can be involved, even outside your parent organization. Both `conversation_preferences` and `cowork_global_instructions` are then hidden, and the term for them is withheld instructions.